Errors are checked at two levels when Go code consumes the streaming tool runner, the beta helper in the Claude API Go SDK that builds messages and runs tool calls. The nesting explains it: one `range` loop sits inside another, and each yields an `err`. The inner loop is `for event, err := range events`, and the outer loop that supplies `events` ranges over `runner.AllStreaming(ctx)`.

```go
runner := client.Beta.Messages.NewToolRunnerStreaming(tools, anthropic.BetaToolRunnerParams{BetaMessageNewParams: params, MaxIterations: 5})
for events, err := range runner.AllStreaming(ctx) {
    if err != nil {
        return err
    }
    for event, err := range events {
        if err != nil {
            return err
        }
        fmt.Print(event.Delta.Text)
    }
}
```